Mei wrote a monitoring script that looks up workloads by putting the Helm release name in front of each object name. She installed the sandbox chart under the release name `staging`, and her script reports that `staging-cma-dispatcher` does not exist.

Nothing went wrong with the install. The cma-sandboxes Helm chart, from the Kubernetes recipe in the anthropics/anthropic-cli repository, gives its objects fixed names and does not prefix them with the release name (the label chosen for one installation of a chart). Whatever the release is called, the Deployment is `cma-dispatcher` and the ServiceAccount is `cma-sandbox`.

Three things assume those names: the dispatcher's defaults, the certificate's name and the fetch container's URL. Mei should change her script to look for the literal names in the namespace where the release was installed, since each release covers one environment in one namespace.